The Volunteer Tracking System that Claude builds in Claude Academy's volunteer management example is an Excel workbook with five interconnected tabs. Volunteer Directory holds contact info and roles. Hours Tracking keeps monthly logs with auto-calculations. Training Tracker shows certification status with conditional formatting. Impact Dashboard presents summary metrics and charts. Reference Data stores dropdown lists and lookup tables. The workbook also includes formulas for automatic totals, visual indicators for status, and filtered views for easy reporting.